Passing arguments as an array keeps a shell out of the path between user input and a spawned process. For a local MCP server that runs git, `execFile("git", ["log", branch])` does this, whereas calling `exec` on the interpolated string `git log ${branch}` is labeled catastrophic. Wrappers around a command-line tool should likewise assemble the whole argv as an array and check any accepted flags against an allowlist. These are the command injection defenses in `local-security.md`, the security reference of Anthropic's `build-mcpb` skill.